**A colleague told me the MCP lessons in the Claude Academy Amazon Bedrock course only show how to define tools. I need the client side, and resources too. Should I look elsewhere?**

Your colleague's summary is incomplete. The "Model Context Protocol" (MCP) part of "Claude with Amazon Bedrock" does include defining tools with MCP, along with project setup and the server inspector. The client side has lessons on MCP clients and on implementing a client. Resources get two lessons, defining resources and accessing resources. Prompts also get two, defining prompts and prompts in the client. The part opens with "Introducing MCP" and wraps up with "MCP review" and a quiz.